**Handover note: the Docker Compose MCP tunnel and the proxies around it**

You are taking over our Claude Enterprise MCP tunnel, which runs on Docker Compose behind the company's HTTP forward proxy. The word "proxy" means two things here, so start with that.

The forward proxy belongs to the network and carries the stack's connections to Anthropic. `mcp-proxy` is a different thing, the tunnel stack's own proxy. Even if the forward proxy inspects a connection, it can't read MCP requests or responses, since those ride inside the inspected connection in a second TLS session that runs between Anthropic and `mcp-proxy`.

Two parts of the stack know the forward proxy's address: the tunnel client and the setup component. Both get it from `HTTPS_PROXY`. The variable's name says HTTPS, but its value begins with `http://`. In `docker-compose.yaml`, the relevant lines look like this, with everything else left out:

```yaml
tunnel-client:
  environment:
    HTTPS_PROXY: http://proxy.example.corp:3128
setup:
  environment:
    HTTPS_PROXY: http://proxy.example.corp:3128
```

The `tunnel-client` service came with an `environment` key, so the line joined the existing one. The `setup` service had none, so we added it. An install that deleted `setup` in order to use its own server certificate sets the line on `tunnel-client` alone.

You won't find `HTTP_PROXY` in the file, and you shouldn't add it. `NO_PROXY` is absent too, and it isn't needed, because connections to Anthropic are the only ones that use the forward proxy. For the same reason, the setting does nothing for other outbound traffic. Image pulls, for example, need their own path out of the network.